A database administrator looking at a colleague's architecture diagram notices two similar pinks. His database and cache are one shade, while a payment provider's service is slightly darker, and he asks whether that is a mistake.

It follows the light-theme palette in the code-map template of Anthropic's Playground plugin, which assigns one node fill (the background of a component's box) to each layer of a system. Two layers use pink:

| Layer | Node fill | Description |
|---|---|---|
| Data | #fce7f3 (pink-100) | Database, cache, storage |
| External | #fbcfe8 (pink-200) | Third-party services, APIs |

His database and cache belong to Data, so they get #fce7f3. The payment provider is a third-party service, which places it in External with the darker #fbcfe8. When adding a storage component, he uses pink-100; for another outside API, pink-200.